Nadia is planning a plugin and has a list of moments when she'd like Claude Code to run something automatically. She needs to match each wish to a trigger.

The plugin-dev hook-development skill summarizes nine hook events, the points at which hooks execute. PreToolUse fires before a tool runs and suits validation and modification. PostToolUse fires after a tool, for feedback and logging. UserPromptSubmit responds to user input, for context and validation. Stop fires when the agent is stopping, for a completeness check, and SubagentStop fires when a subagent is done, for task validation. SessionStart is for context loading when a session begins, and SessionEnd is for cleanup and logging. PreCompact runs before compaction to preserve context. Notification fires when the user is notified, for logging and reactions.

Nadia's wish to vet a write before it happens maps to PreToolUse.